**Q: The functionality bar in ip-legal's `/clearance` skill is about designs and trade dress, correct?**

Correct. The knockout table in that skill, from Anthropic's claude-for-legal repository, labels the bar "Functional (for design marks / trade dress)." It is one of eight intrinsic bars that the skill checks before any database search, all of them problems that can kill a mark regardless of prior registrations. By the skill's definition, a feature is functional when it is essential to use or when it affects cost or quality. The condition for a flag has two parts: the mark is a design mark, and the feature performs a function. Claude is told to report either "no issue identified" or a specific flag with a one-line reason.